**The Three-Stage Attack Chain and Its Defenses, as Described in Anthropic's Profile of Outtake**

Anthropic's July 2026 article on Outtake, an AI cybersecurity platform, argues that strong safeguards and controls do not fully stop misuse of AI, because bad actors can hide malicious intent behind purposes that look benign. A code generation platform can produce a convincing login portal. Agentic go-to-market tooling can distribute phishing attacks, and image generation can spoof an identity. Alex Dhillon, who founded Outtake in 2023 after working on Palantir's moonshot team and serves as its CEO, described the effect: "The average attack is not only executed faster because of AI, but it also captures deeper access due to AI".

According to the article, attackers who target a company typically follow three stages, and AI has accelerated the sequence. First they weaponize public data, harvesting what is openly available about the organization, its executives, and its employees. Next they build impersonations as lures; one example is a fake website whose fraudulent login page tricks victims into handing over credentials. Finally they use the access gained to exploit internal systems and reach the most valuable and sensitive assets.

The sequence is predictable, yet the article says legacy security tooling covers one slice at a time. Threat intelligence tools watch the public-data stage, brand protection tools look for impersonations, and endpoint tools guard internal systems.

Outtake's approach is to unify the full digital trust attack chain into a single defense. Fleets of AI agents autonomously detect, investigate, and dismantle threats aimed at customers that include leading AI labs, major hedge funds, and US federal agencies.